**Why a root cause investigation starts with the clocks**

Systems in a plant do not agree on how to write a timestamp. One may use local plant time, another UTC, and a third may attach no zone. Sensor readings, inspection results, production records and maintenance entries therefore have to be brought onto a single timeline that accounts for time zones, centred on the event being investigated. That job is Step 1 of root-cause-capa, the root cause and corrective action skill in Anthropic's Claude for Manufacturing plugin, which treats it as both the bulk of the effort and the riskiest step it has.